**Where log output goes when stdout is taken**

When an MCP (Model Context Protocol) server uses the stdio transport, its standard output stream is occupied by the protocol. Log messages therefore go to the other stream, stderr. Anthropic's mcp-builder skill follows this practice in the one-screen example of its Node/TypeScript guide for SDK v2, where the server announces that it has started through `console.error`:

```typescript
console.error("example-mcp-server running on stdio");
```